The gotchas file of the canva-creator skill, in Anthropic's small-business plugin, states that Canva caps API usage at 100 requests per minute per token. It puts the cost of one design at about 5 API calls, covering autofill, export and polling. By that arithmetic, a 10-row campaign with 4 candidate designs per row generates 40 designs and roughly 200 API calls, and the file adds that the math gets worse with parallelism.